A copy-paste slip is the suspect at a karaoke-playlist assistant on Claude Platform. The review script reuses one set of request headers for a whole batch of flagged messages, and certain messages return "not found" no matter how often it retries.

Two possible causes of a lasting 404 on Claude Platform involve user profiles. A message read, the Safety Cases API request that reads a flagged message, can fail when the `anthropic-user-profile-id` header doesn't match the message. It can also fail when the message was sent with a user profile and the credential can't read such messages.

The developer should compare the header value with each failing message, then consider whether the credential can read messages sent with a user profile. The message might also have expired, be no longer flagged, or be listed in none of the Safety Cases. If it stays unreadable, investigate it another way.